**Five mistaken beliefs about linked billing errors**

Linked billing in Claude Platform OAuth (beta) rests on a *connection*, the record that ties a customer's Claude organization to one of an app's user profiles. Each belief below leads to faulty handling.

**"The Claude API returns every error."** It returns the errors that occur while a customer is billed. Errors during linking come from `auth.claude.com` and reach the app on its redirect URI or from the code exchange. After any linking error, that attempt has made no connection.

**"`the user declined the request` means they clicked Cancel."** That `access_denied` description covers **Cancel**, but also an approval page with no organization to offer, a **Who can link** setting that blocks linking, and a person absent from the **Test users** list of an app that isn't live. Report only that linking didn't complete, and ask the person to check their Claude account and their role in the organization.

**"One organization can link to several of my profiles."** At any time an organization holds one connection to a given app, and a profile holds one as well. A conflict returns `user_profile_already_linked`. How `error_description` begins tells you which side conflicts, but the profile holding the connection is never named.

**"A successful pushed authorization request proves there's no conflict."** That request succeeds regardless. The error appears later: on the redirect URI with `state` if the person returns, or from the token endpoint's code exchange if the connection was made after the approval.

**"This behavior is final."** As a Beta Service, Claude Platform OAuth is prerelease software under the Service Specific Terms and your agreement with Anthropic, for example the Commercial Terms of Service. Its endpoints, parameters and behavior can change, and it might not be suitable for production use.